Halfway through connecting a sports-highlights captioner to the Claude API, a developer has to tell Anthropic which workload is allowed in and doesn't know what name to give. The company runs SPIRE, and the developer is setting up Workload Identity Federation.

The name is the workload's SPIFFE ID, a URI of the form `spiffe://<trust-domain>/<path>`. It comes from a SPIRE registration entry, which maps runtime selectors (properties such as a Kubernetes namespace or a Unix user ID) to that ID. Every workload that calls the Claude API this way needs an entry.

The developer first checks whether the captioner already has one. If so, its SPIFFE ID, for example `spiffe://prod.example.com/ns/inference/sa/worker`, goes into the `subject_prefix` of the Anthropic federation rule. If not, the developer creates the entry with `spire-server entry create` and then uses the new ID.